**`DISABLE_TELEMETRY`, `DO_NOT_TRACK` and skill sync**

`DISABLE_TELEMETRY` and `DO_NOT_TRACK` are environment variables that turn off feature-flag fetching in Claude Code. Fetching is normally one of the requirements for a terminal session to sync skills from a claude.ai account without `CLAUDE_CODE_SYNC_SKILLS`. On v2.1.341 or later, a session that sets only `DISABLE_TELEMETRY` or `DO_NOT_TRACK` can still sync. That allowance ends if `ANTHROPIC_BASE_URL` also points at a host other than Anthropic's, in which case the session can't sync.